**Our federation rule currently covers every workspace. How do I narrow it with Terraform, and does setting one workspace ID mean exactly one workspace?**

Make two changes to the `anthropic_federation_rule` together in one apply of the Anthropic Terraform provider: turn `applies_to_all_workspaces` off and give the rule its own `workspace_id`.

```hcl
applies_to_all_workspaces = false
workspace_id              = "wrkspc_00000000000000000000000"
```

That doesn't guarantee a single workspace. Afterwards the rule is enabled in the workspaces on its `workspace_ids` list and nowhere else, and that list may contain more entries than the ID you just set. Each `anthropic_federation_rule_workspace` resource, for example, enables the rule in one additional workspace. Inspect `workspace_ids` to see the rule's actual reach.